`claude-opus-5`, the ID of Claude Opus 5, is a valid target for `tool_choice` type `any` because the model supports forced tool use. With `disable_parallel_tool_use` set to `True` in the Python SDK, it calls exactly one tool. The same `tool_choice` sent to a model without forced tool use gets a 400 error.

```python
client = Anthropic()

response = client.messages.create(
    model="claude-opus-5",
    max_tokens=1024,
    tools=[
        {
            "name": "get_time",
            "description": "Get the current time in a given timezone",
            "input_schema": {
                "type": "object",
                "properties": {"timezone": {"type": "string"}},
                "required": ["timezone"],
            },
        }
    ],
    tool_choice={"type": "any", "disable_parallel_tool_use": True},
    messages=[{"role": "user", "content": "What time is it in SF and NYC?"}],
)
print(response.content)
```